Four steps take a finalized contract from hand-off to signature in Anthropic's legal plugin: the document is accepted, it is run through a pre-signature checklist, the signing is configured, and it is routed for signature. The checklist comes before signing details are gathered, and routing comes last. This sequence is the workflow of /signature-request, a skill in the Legal Productivity Plugin within anthropics/knowledge-work-plugins.